An office administrator at an advisory firm is cleaning out shared folders after a campaign and must decide what to keep. The SEC compliance checklist in Anthropic's Claude for Financial Advisors plugin, a snapshot as of July 2026, summarizes the SEC's books and records rule, Rule 204-2.

According to the checklist, the adviser retains a copy of every advertisement. It also retains communications relating to advice given or to the receipt or disbursement of funds or securities.

Supporting material is kept as well: the substantiation backup for material claims of fact, the questionnaires or surveys behind ratings, and written agreements with promoters. For the campaign folder, that means the final ads stay, together with the evidence for their factual claims, the survey behind any rating cited, and any written promoter agreement.